**A sample PDF upload in the Claude API: not downloadable, session scope**

A PDF marked as not downloadable and carrying a session scope is the case that the Claude API reference uses to illustrate a successful file upload. In the JSON, that appears as `"downloadable": false` and as a `scope` object containing `"type": "session"`, next to `"mime_type": "application/pdf"` for the file `document.pdf`. The sample is the 200 response shown for Upload File, the beta method at `POST /v1/files`.